**Q: What does linkedin-sales-navigator do, and how old are its notes?**

`linkedin-sales-navigator` is one of the two components of Sales Navigator Guide by Khalid Saidi, an independent plugin on the Claude marketplace that is not affiliated with LinkedIn. Its description directs Claude to explain LinkedIn Sales Navigator from the author's paraphrased notes on the product's public help articles, dated 2026-11-05. Beyond explanation, the component tells Claude to help the user with three tasks: planning prospecting, interpreting results that the user shares, and drafting outreach. A user could, for example, share results and ask what they mean, or ask for help with an outreach message.